**Two entries hit a 529, and only one gets another chance**

Picture two client-side fallback entries in the Claude SDK, both retrying a refused `speed: "fast"` request at fast speed. One left `speed` out and the other wrote `"fast"`. When the retry fails with a 529 error, or a 429, the first is resent once with no `speed` field. The second isn't slowed down, because an explicit `"fast"` means fast only. The SDK's refusal fallback middleware makes this distinction by whether the entry omitted `speed`.